The last software launch at a hotel group went badly: staff opened the app on Monday morning and half its integrations failed. The systems engineer preparing the next one wants proof that everything works before any employee sees it.

He is rolling out Claude Desktop through the group's AWS account, and Anthropic's June 22, 2026 announcement describes checks for that stage. Admins deploying on AWS, Google Cloud, or Microsoft Foundry can do three things before rollout. They can test every connector, such as the Microsoft 365 connector for mail and documents. They can confirm which Claude models their provider serves. They can also verify the connection.

Anthropic's deployment guide for admins walks through this pre-rollout validation, along with SSO (single sign-on) and policy templates.